Connector usage from Claude Code alone can be isolated with the value `claude_code`. The other four choices are `chat`, `cowork`, `office_agent` and `chat_cowork_unified`, the last working only where Chat and Cowork unified is available. These are the values of the `product` dimension in `filter[]` on the Claude API's Get Connector Usage endpoint, which needs a Claude Enterprise plan and an API key with the `read:analytics` scope.

```
GET /v1/organizations/analytics/connectors?date=2026-06-10&filter[]=product:claude_code
```